**Comparison: upstream httpx-aiohttp 0.2.0 and the copy in the Anthropic SDK for Python**

The Anthropic SDK for Python (repository anthropics/anthropic-sdk-python) keeps three files copied from the httpx-aiohttp library in `src/anthropic/_vendor/httpx_aiohttp/`. Anthropic PBC added a provenance header, which is a note on where the code came from, to the top of each file in 2026. What lies below that header compares with the upstream source distribution (sdist) as follows.

| File | Size in the sdist | Below the added header |
|---|---|---|
| `__init__.py` | 305 bytes | Byte-identical to upstream |
| `client.py` | 1,805 bytes | Byte-identical to upstream |
| `transport.py` | 7,109 bytes | Differs only by the modifications listed in NOTICE.md |

The directory's NOTICE.md records a sha256 hash for the sdist and one for each of these three upstream files.

All of the differences in `transport.py` below the header are in `AIOHTTP_EXC_MAP`, which maps aiohttp exceptions to httpx exceptions. Anthropic PBC changed two of its entries, with the aim that a connection failing without a timeout is not reported as a timeout.

| aiohttp exception | Upstream mapping | Mapping in the SDK's copy |
|---|---|---|
| `aiohttp.ClientConnectionError` | `httpx.ConnectTimeout` | `httpx.ConnectError` |
| `aiohttp.ConnectionTimeoutError` | No entry | `httpx.ConnectTimeout` |

The first row alters an existing entry by replacing a timeout type with `httpx.ConnectError`. The second row adds an entry that upstream lacks, and NOTICE.md explains that it is there so a connect timeout keeps the type that upstream gives it.